A university's course-advising assistant reaches Claude through Microsoft Foundry, while a sister campus runs the same code on Google Cloud. Both want semester-long advising chats summarized automatically, and the shared developer needs to know whether either deployment offers that, and at what maturity.

Threshold compaction, which summarizes older context once a conversation reaches a token threshold, is offered on both. Its status is beta on every platform that has it:

- Claude API
- Claude Platform on AWS
- Amazon Bedrock
- Amazon Bedrock (bedrock-runtime)
- Claude Models on Google Cloud (Anthropic managed)
- Claude Models on Google Cloud (Google managed)
- Microsoft Foundry

Neither campus gets a generally available version by choosing a different host. In a Messages API request, the feature is enabled with a `compact_20260112` edit in `context_management.edits`, and its beta header is `compact-2026-01-12`.